**Stable or beta: what's the status of Claude's interleaved thinking on Microsoft Foundry and Google Cloud?**

Stable on both. Interleaved thinking, where Claude reasons about a tool result before its next call or answer, has stable availability on seven platforms:

- Claude API
- Amazon Bedrock
- Amazon Bedrock (bedrock-runtime)
- Claude Platform on AWS
- Claude Models on Google Cloud (Anthropic managed)
- Claude Models on Google Cloud (Google managed)
- Microsoft Foundry

One exception applies on all seven, and it depends on the model. Claude Opus 4.5 and Claude Haiku 4.5 interleave only with the deprecated extended thinking and the beta, whose header is `interleaved-thinking-2025-05-14`.